**Does the Claude usage report lump all input tokens together?**

*I assumed the organization usage report only gives input and output totals, so I can't see the effect of prompt caching. And web search isn't in there at all, right?*

Both assumptions are wrong. The `/v1/organizations/usage_report/messages` endpoint, part of the legacy Usage and Cost API for Claude Console organizations, measures four kinds of tokens: uncached input, cached input, cache creation and output. That split lets you see cached input and cache creation separately from uncached input when you tune prompt caching. The same endpoint also tracks usage of server-side tools, with web search as one example. You need Admin API credentials, such as a Console Admin API key, to request the report.